**`setting_sources=[]` in `ClaudeAgentOptions`**

`setting_sources` set to an empty list tells an agent built with the Claude Agent SDK for Python to load neither user settings nor project settings. The agent then uses only the MCP (Model Context Protocol) servers configured in the code. In this example, `git_mcp` is a dictionary defining the Git server, and it is the only MCP server the agent has:

```python
ClaudeAgentOptions(
    model="claude-opus-5-5",
    mcp_servers=git_mcp,
    setting_sources=[],
)
```